The Analytics API, which gives Claude Enterprise organizations programmatic access to their usage and engagement metrics, can be enabled only by the organization's Primary Owner, who is also the only person able to create its keys. Both steps happen at Organization settings > API. Under APIs, the Primary Owner turns on Analytics API. Under Keys, they click "+Create key" and select the `read:analytics` scope.